Yusuf just created a new GitHub personal access token for his release-notes agent and wants proof that it works. The agent uses the Claude Agent SDK with the remote GitHub MCP (Model Context Protocol) server, configured under the name `github`.

The evidence is in the system init message, which lists the MCP servers and their status:

```typescript
if (message.type === "system" && message.subtype === "init") {
  console.log("MCP servers:", message.mcp_servers);
}
```

With this TypeScript check, a `status` of `connected` for `github` confirms that the token works. Yusuf might see `pending` instead, which can happen when Claude Code has a cached tool list for the server. If the status is `failed` or `needs-auth`, he should look into the error before trusting the result, since the agent can fall back to built-in tools when the server is unavailable.